**Q: Our teams write in several languages. Where do the Claude Enterprise Plugins API methods live in the SDK, and is there a command-line option?**

They are grouped under the client's organization namespace, `client.organization`, whose spelling differs in some languages:

- C# and Go: `client.Organization`
- Java and Rust: `client.organization()`
- PHP: `$client->organization`

On the command line, the `ant` CLI exposes the endpoints under `ant organization`. The SDK and the CLI both add the `anthropic-version` header, so you don't set it. This Python example expects an Enterprise Admin API key in `ANTHROPIC_API_KEY`:

```python
client = anthropic.Anthropic()

plugins = client.organization.plugins.list(owner_type="organization", limit=20)
```